Code Mode in Claude Code is an experimental opt-in in which Claude writes JavaScript that calls tools. It is off by default, and trying it takes two steps. First, the user sets:

```
CLAUDE_CODE_EXPERIMENTAL_CODE_MODE=1
```

Then the user runs the following on version 2.1.323 or later:

```
claude
```

Anthropic gave these instructions on November 12, 2026, and noted that the Code Mode docs list other requirements.